The workspace region on Claude Platform on AWS has a narrower job than its name suggests. It determines the gateway endpoint that clients call and where AWS-side resources such as IAM, CloudTrail and billing are scoped. Model inference is not pinned by it. Fixing the geography of inference takes a separate control: `inference_geo` set on each request (supported on Claude 4.6 and later models) or a default configured on the workspace.